Before adding anything new to his setup, Tomasz, a freelance developer building a booking app for a dance school, likes to know exactly what comes in the package and what each piece does. He is considering Human Design, a plugin in the Claude plugin marketplace.

Under "What's included," the Human Design listing shows a single item, a skill named human-design. The listing describes its job as designing and building interfaces that look made by a person for the product, not generated. It names the kinds of work as marketing sites, web apps, desktop and mobile apps, and online stores, so a booking app for the web or for phones fits the stated range. The description adds that the skill derives a design identity from the subject, which in Tomasz's case is the dance school.